**One skill, three surfaces**

An author who wants the same skill in Claude.ai, in Claude Code and through the API does not need separate versions. Anthropic's guide to building skills for Claude says a skill behaves identically on all three and can be written once with no changes, provided the environment supports whatever dependencies that skill needs. The guide lists this property among its core design principles under the name portability.